An operations manager at a retailer is asked to get rid of one Claude conversation left over from a trial run. He wants to read it first, to be sure he has the right one and that nothing in it is still needed.

Anthropic's Compliance API provides a call for each step:

```
GET /v1/compliance/apps/chats/{claude_chat_id}/messages
DELETE /v1/compliance/apps/chats/{claude_chat_id}
```

The `GET` call retrieves the message history and file metadata for that specific chat. The `DELETE` call permanently deletes the chat along with all associated messages and files. Deletion is a destructive operation that cannot be undone, which is why the order matters: he reads the messages and checks the file metadata first, confirms the `{claude_chat_id}`, and only then sends the delete request.